Save skill is the final step in the easiest method of creating a custom Skill, which is a conversation with Claude. No code or manual file creation is needed. Start a new chat and describe the skill, for example "I want to create a skill for writing quarterly business reviews." Answer Claude's interview questions about the workflow, and upload reference materials if you have them, such as templates, style guides, brand assets, or examples. Claude then generates a file with the structured skill, and Save skill adds it to your Skills list.